**Backlog of pending posts in Bolta. clearing-house is the one for reviewing those once there are 8 or more, correct?**

Correct. In the Bolta for Social Media plugin on the Claude marketplace, the listing for clearing-house says to use it when 8 or more posts are waiting. It reads everything in Bolta that is waiting for your yes and returns numbered advice to approve, edit or drop. That advice is checked against three things: your voice, your best posts, and what is already scheduled. What clearing-house returns is advice, and by default the plugin lets nothing go out until you say yes.